Yusuf opens a bug against his own code. His onboarding wiki for a language-learning app company shows Claude Enterprise settings pulled automatically, and one value contradicts the notes an administrator kept about what she chose.

The code may well be correct. Yusuf reads from the Compliance API's effective organization settings endpoint, `GET /v1/compliance/organizations/{org_uuid}/settings`, which reports what is enforced for a linked organization. That can differ from what an administrator configured, because four things are applied first:

- regulatory restrictions, such as HIPAA
- feature-availability rules
- defaults for the organization's type
- dependencies between features

As one example of a dependency, `code_execution_network_egress_enabled` comes back `false` whenever code execution is off. Yusuf relabels the wiki column "in force" rather than "configured", and he keeps the administrator's notes as a separate record of her choices.